**File paths used by the commercial-legal cold-start-interview skill**

The cold-start-interview skill of the commercial-legal plugin, in Anthropic's claude-for-legal repository, works with three CLAUDE.md locations. It takes the plugin-root template as the scaffold for the practice profile, the document describing the team's practice, and writes the finished profile to the config path, creating parent directories as needed. When a file exists at the old cache path but not at the config path, it is copied forward before anything else proceeds.

```
template:       ${CLAUDE_PLUGIN_ROOT}/CLAUDE.md
config path:    ~/.claude/plugins/config/claude-for-legal/commercial-legal/CLAUDE.md
old cache path: ~/.claude/plugins/cache/claude-for-legal/commercial-legal/*/CLAUDE.md
```